Priya is building an internal form where team leads ask for a new group in the company's Claude Enterprise tenant. She needs to know which inputs the form should collect and how to validate them before her backend forwards the request.

Her backend calls the Create RBAC Group endpoint of the Claude API, `POST /v1/organizations/rbac_groups`, which is open to Claude Enterprise organizations only. Its body has a single parameter, `name`, a string that names the RBAC Group. The minimum length is 1 character and the maximum is 255. One text box is therefore enough, and the form should refuse an empty value or anything longer than 255 characters. A valid body looks like this:

```json
{
  "name": "Engineering"
}
```

No other body parameter exists on this endpoint.